Aisha marked the Microsoft 365 connector's email tool as requiring her sign-off, yet Claude sent a message without stopping to ask. The explanation may be **Permission mode**, a message box setting. In **Auto**, Claude can use a tool set to **Needs approval** without asking unless an automated check flags the action as risky, and new conversations can start in **Auto**. That check can miss risky actions. Selecting **Skip all approvals** in Cowork removes the check as well. To approve every change herself, Aisha selects **Manual**, which can also read **Manually approve**, if her message box has the setting. On her phone, in Claude for iOS or Android, she selects **+** to find it. She sets it before asking for a change. On Team and Enterprise plans, an Owner or Primary Owner can limit these choices.